Kenji teaches private guitar lessons and has never had a website. He wants one at his own web address, with mail to that address passed on to him and a way for students to pay. He also worries that a new site will sit unseen, since parents look for teachers through search engines and by asking AI assistants.

According to its listing in the Claude marketplace, the Hermoso plugin handles both halves of this from Claude. For the launch, it says a user can "put your own website live with your domain, email forwarding and payments," which matches Kenji's three requirements. For visibility, it says the user can "get it found in search engines and AI answers."

These abilities are Hermoso's own claims in its listing, which presents them as part of one plugin holding seven Hermoso connections, alongside advertising and social posting features.